During an afternoon outage, the bootstrap server at Felix's media company, the HTTPS endpoint that returns each user's Claude Desktop configuration, was unreachable for twenty minutes. Editors who had been working since morning noticed nothing, but a producer who launched the app mid-outage was stuck at sign-in. Felix, the on-call engineer, has to explain the difference.

When Claude Desktop fails to re-fetch a bootstrap response, it keeps the last good response from the current session and retries. That covered the editors. The app enters the degraded state only when there has never been a usable response in that session, which was the producer's case.

The response is held in memory and isn't saved for the next launch, so an earlier session's copy doesn't help. To shrink such gaps, Felix can run the endpoint across multiple replicas or regions behind a load balancer.